`case_closed` is the value of `error.details.error_code` in a 400 error from Anthropic's Safety Cases API (beta). It appears when a valid but different response is sent to a Safety Case that is already closed. Anthropic counts the first response to a case, whether it came through the API or as a file. Repeating that same response is not an error: it returns 200 and changes nothing, which makes retries safe.